**Asking for named, grouped, and gap-checked SOC 2 files**

Suppose the desired result is a folder where every title reveals a document's type, effective date, and control area, where files sit in control categories like Access Control, Change Management, and Incident Response, and where control areas lacking documentation are called out. A user gets there by listing those three outcomes and adding two facts about the audit: its scope (security, availability, and confidentiality, for instance) and its period. Together these make a model SOC 2 audit-prep prompt for Claude Cowork in the Claude desktop app.